The Claude Compliance API can delete projects in the new projects experience, along with their files, as of December 11, 2026. Deleting such a project also deletes its remote sessions, and that can affect chats that continue in those sessions. Export anything you must keep before you delete the project.